**I work in clinical operations and my tasks sprawl over whole study folders and several apps. A coworker said Claude Cowork is the fit. Is she right?**

She is. Anthropic's Claude Science product guide recommends Claude Cowork, the desktop application where Claude works across local files and connected systems, for study- and submission-level work that spans folders and apps. The guide's examples include:

- Reviewing every site monitoring report in a study folder.
- Reconciling a TMF (trial master file) section.
- Drafting a CSR (clinical study report) section from a folder of TLFs (tables, listings and figures).
- Reviewing SAE (serious adverse event) narratives against the protocol and flagging any that meet expedited reporting criteria.